**Q: I figured read access to the repo and the Claude Code engine would be enough in our launcher's macOS sandbox. Does Claude Code really need to read anything else?**

It does. When a corporate launcher starts Claude Code for Claude Desktop on 3P inside your own macOS sandbox, that sandbox must allow reading at least the following, beyond Apple's `bsd.sb` profile and `process-fork`:

- the certificate files
- `/etc/hosts`
- `/Library/Application Support/ClaudeCode/`
- `~/Library/Application Support/Claude-3p/local-agent-mode-sessions/`
- `com.anthropic.claudecode.plist` under `/Library/Managed Preferences/`
- `~/Library/Caches/claude-hostloop-plugins/`

It also has to let Claude Code read the owner and permissions of four folders: `/`, `/Library`, `/Library/Application Support`, and `/Library/Managed Preferences`.